**How to read a triage output from `/privacy-legal:use-case-triage`**

The use-case-triage skill in the privacy-legal plugin (Anthropic's claude-for-legal repository on GitHub) gives Claude a template for reporting whether a processing activity needs a privacy impact assessment (PIA) or a data protection impact assessment (DPIA). Read the fields in this order.

1. **Start with the bottom line.** It gives the result with a one-sentence reason.
2. **Confirm the ACTIVITY field.** It states the processing as Claude understood it.
3. **Note the CLASSIFICATION.** The four values are PROCEED, PIA REQUIRED, DPIA MANDATORY and STOP.
4. **Look at the three checks**, which appear in this form:

```
**House trigger met?** [Yes / No]
**GDPR mandatory DPIA trigger?** [Yes — [trigger] / No / N/A (GDPR not in footprint)]
**Privacy policy conflict?** [None / Yes — [specific conflict]]
```

The house trigger is the team's own configured criterion for running a PIA. The conflict line reflects Step 4, where Claude is told to check the activity against each commitment under `## Privacy policy commitments` in `~/.claude/plugins/config/claude-for-legal/privacy-legal/CLAUDE.md`.

5. **Match the reasoning to the classification.** It runs 1-3 sentences. Under PROCEED it should say what makes the activity safe under current policy, under a PIA or DPIA result what creates the obligation, and under STOP the specific commitment or principle in conflict.
6. **Check the lawful basis line.** It belongs to PIA REQUIRED and DPIA MANDATORY results when GDPR is in the footprint. The options are Consent, Contract, Legitimate Interest and Legal Obligation, and Claude may instead mark it "unclear — needs determination in PIA."

The plugin describes every output as a draft for attorney review and not a legal conclusion.